**Does a spend cap change how session data is kept?**

Adding a dollar limit leaves retention as it was: the transcript stays until you delete it, because Claude Managed Agents sessions are stateful. ZDR eligibility doesn't apply either, with one exception for self-hosted Managed Agents under Legacy ZDR. The limit itself, called a session budget, is a beta feature on three platforms: Claude Platform on AWS, Claude Models on Google Cloud (Anthropic managed) and the Claude API.